`general_harms` is a refusal category on Claude Opus 5.6 that stands even when a request names fallback models, and `reasoning_extraction` behaves the same way. Server-side fallback (beta), which retries refused requests on another model through the `fallbacks` parameter and the `server-side-fallback-2026-07-01` beta header, does not retry either one. The category is visible in `stop_details.category`. When it reads `reasoning_extraction`, change the prompt instead.